**Q: Before I run the privacy-legal cold-start interview, I'm gathering files. My understanding is that it wants three documents, and that the privacy policy can just be a link. Have I got that right?**

Yes. The `cold-start-interview` skill in the privacy-legal plugin of Anthropic's claude-for-legal repository names three seed documents and tells Claude to read all of them: your privacy policy (a URL or a file), your data processing agreement (DPA) template, and one reference privacy impact assessment (PIA). The skill then has Claude extract three things: the policy commitments, the DPA positions, and the PIA structure. For the DPA positions, Claude is also told to note deltas, meaning differences from the stated positions.